To install the ElixirLS language server with Homebrew, a developer runs the following command:

```
brew install elixir-ls
```

Nix is a second installation route, and building from source is a third. Separately from the language server, Elixir and Erlang must each be installed. These setup requirements are the prerequisites listed in the Claude marketplace for Elixir LS, the plugin that connects ElixirLS to Claude Code.